Server tools on Claude Platform are tools that the developer declares and Anthropic executes. The declaration is an entry in the `tools` array of a `messages.create` call. Execution takes place on Anthropic's infrastructure, so there is no tool code to write and no sandbox or search crawler to host. In the Anthropic Python SDK, a single entry enables web search:

```python
import anthropic

client = anthropic.Anthropic()

response = client.messages.create(
    model="claude-opus-5",
    max_tokens=1024,
    tools=[{"type": "web_search_20260209", "name": "web_search"}],
    messages=[{"role": "user", "content": "What is Anthropic's latest model release?"}],
)
```